`control`, `action` and `status` are fields on Security posture activities in the Compliance API Activity Feed, and each can gain new values. A pipeline feeding your security information and event management (SIEM) system should therefore keep activities even when no detection rule lists their value. The `action` field shows the stakes: a value you have never seen can record an acceptance of risk, meaning someone accepted not meeting a security control.